**Dreams in Claude Managed Agents just tidies the documents already in a memory store, right? One input, edited in place?**

Both parts of that need correcting. Dreams is a job with two inputs: a memory store, which is a collection of text documents that an agent reads and writes across sessions, and the transcripts of past sessions. The job therefore works from the record of earlier sessions as well as from what the agent saved.

Its output is a new, reorganized memory store, which the job writes after reading those two inputs. So expect a Dreams run to produce a new store rather than to be an in-place edit of the one that you supplied.